One column is empty in the report for a grant-proposal drafting tool. The developer built it with `build-report-lite.mjs`, the lite eval report builder in the claude-api skill, and the column for her revised prompt has no numbers at all.

A lite report needs a short inspection before anyone else sees it. The header's variant count and case count should match what was run, a variant being one evaluated version of the app. Every per-variant column should also show numbers.

A blank column has two possible causes. The first is that the runner's `grade` output isn't in the `{metric_id: number}` dict form, a mapping such as `{"clarity": 0.8}`. The second is that every rep, meaning every repeated run of a case, had a non-ok `status`. She looks at `grade` and `status` in that variant's results to learn which applies, fixes the cause, and rebuilds `report.html`.